Photos and video from Taiwan's CNA (中央社), as opposed to written articles, have their own set of search tools in Claude's connector for that organization. The set consists of `cna-video-footage-search`, `cna-newscast-search`, `cna-video-news-search` and `cna-photo-search`, each name ending in `-search`. These tools come with 中央社新聞 CNA TAIWAN NEWS, listed at claude.com/marketplace/plugins/cna-mcp.